**`mcpServers` as a temporary home for the forward proxy**

`mcpServers`, in full `networkPolicy.egress.mcpServers`, is a key in the egress policy of the Helm chart for Claude Enterprise MCP tunnels. An HTTP forward proxy listed there on a running stack is a temporary entry. It stays until the tunnel client's `doctor` check shows each pod connecting through the proxy. At that point the proxy's IP ranges and port go into `networkPolicy.egress.anthropic`, and its entry leaves `mcpServers`. Other entries under that key are left as they are.